A security architect at an asset manager reviews a proposal to let an AI agent read statements sent in by other firms. His concern is simple: someone outside the company could hide instructions in a statement, and the agent might act on them.

The GL Reconciler managed-agent template in Anthropic's anthropics/financial-services repository is designed around that risk. The agent reads counterparty and custodian statements, which are authored by outsiders and may carry adversarial instructions. The template is therefore split into tiers so that a payload in such a document cannot reach a shell, a write tool or a firm system. The `reader` touches the untrusted documents and has only `Read` and `Grep`. The orchestrator holds the read-only ledger connectors. The `resolver` holds the write tools. Neither of those two tiers touches the untrusted documents.